Writing a go-live runbook for a piano-tuning scheduler, a developer needs a short list headed "stop and escalate". The assistant's workspace uses Enterprise Frontier Safeguards, a beta feature, on Claude Platform on AWS, and two outcomes of the setup check belong on that list. Both go to the Anthropic account team before any real traffic is sent.

The first is a shared bucket. When a different workspace already delivers data to the bucket selected under **Sealed Safety Data storage** (encrypted prompts, responses and model reasoning), new objects there can't confirm this workspace's change.

The second appears on the Claude Console Workspaces page. With the workspace selected, **Cases, transcripts** under **Data retention** should show the bucket picked under **Safety Case and Transcript storage**. If that entry is absent, or names some other bucket, the developer escalates.